Guests of a ski resort ask its app whether a lift is running, and the answer should come from the live status feed rather than a guess. The app uses Claude Sonnet 5.6, which doesn't accept forced tool calls: in the Claude Messages API, `tool_choice` of type `any` or `tool` returns a 400 error on it, as on Claude Opus 5.6. The approach for such models is to leave `tool_choice` at `auto`, its default, and state in the prompt when to use the tool. Claude Sonnet 5.6 might still answer without calling it, so this Python SDK code looks for a `tool_use` block, the content block that represents a call:

```python
import anthropic

client = anthropic.Anthropic()

lift_tool = {
    "name": "get_lift_status",
    "description": "Returns whether a named ski lift is open right now.",
    "input_schema": {
        "type": "object",
        "properties": {"lift": {"type": "string", "description": "The lift name."}},
        "required": ["lift"],
    },
}

response = client.messages.create(
    model="claude-sonnet-5-6",
    max_tokens=1024,
    tools=[lift_tool],
    messages=[{
        "role": "user",
        "content": "Call get_lift_status before answering any lift question. Is Summit Chair open?",
    }],
)

calls = [block for block in response.content if block.type == "tool_use"]
if not calls:
    print("No tool call was made; the answer is not from the live feed.")
```